# Questions and answers: inspecting a plugin version

These answers apply to the Plugins API, which Claude Enterprise organizations call with an Enterprise Admin API key. Claude Platform (Claude Console) organizations and organizations with HIPAA readiness enabled do not have access.

**How do I read one version's metadata?**
Send `GET /v1/organizations/plugins/{plugin_id}/versions/{version}` with the `read:plugins` scope. In the Python SDK:

```python
import anthropic

client = anthropic.Anthropic()

version = client.organization.plugins.versions.retrieve(
    "latest",
    plugin_id="plugin_01Hq3vX8kZcN2mB7pR4tY9wL",
)
print(version.id, version.manifest_version)
```

**Does `latest` always name the same version?**
No. It is evaluated per request against the plugin's `latest_version_id`. Pass a version ID in its place to refer to one fixed version.

**Which endpoint returns the actual files?**
Append `/content` to the path of a specific version ID: `GET /v1/organizations/plugins/{plugin_id}/versions/{version}/content`. The response is the stored `.zip` archive, sent as `application/zip`, and `read:plugins` is again sufficient.

**Can I download a version that members are not receiving because of its scan?**
Yes. A version carries a `content_scan` result, and the archive is returned regardless of what that result is. Versions withheld from members remain open to inspection.

**Is the archive modified on the way out?**
It is served exactly as it was stored.

**Can I publish a downloaded archive again?**
You can upload it unchanged as a new version when the plugin is organization-owned, sits in a `manual` marketplace, and the archive satisfies the upload requirements currently in force. The upload uses `POST /v1/organizations/plugins/{plugin_id}/versions` and requires `write:plugins`.